**When to install packages for spreadsheet work**

A failed import or a missing command is the only situation in which Anthropic's xlsx skill calls for installing a pip package, because the ones it needs are already present. Running LibreOffice (`soffice`) in a sandboxed environment is set up automatically as well, by the script `scripts/office/soffice.py`. Besides LibreOffice, the skill's listed dependencies are the preinstalled packages `markitdown`, `pandas` and `openpyxl`.